**One shell command per Claude Code account**

To launch Claude Code under a work account while leaving `claude` on the personal account, Bash and Zsh users can define a second command that points the `CLAUDE_CONFIG_DIR` environment variable at another configuration directory. Login and setup for that directory happen on the command's first use in a newly opened terminal. Two Claude Console sign-ins without an API key aren't kept apart this way. This line in `~/.zshrc` or `~/.bashrc` creates the command, named `claude-work`:

```bash
alias claude-work='CLAUDE_CONFIG_DIR=~/.claude-work claude'
```